**`MCP_DISCOVERY_CACHE` in Claude Code**

`MCP_DISCOVERY_CACHE` switches Claude Code's MCP (Model Context Protocol) discovery cache: `1` turns it on and `0` keeps it off. Unset, the cache is off unless a gradual rollout has enabled it for the account. While the cache is on, a remote HTTP or SSE server that was used before can show the `cached` status. That status requires Claude Code v2.1.221 or later.

```bash
export MCP_DISCOVERY_CACHE=1
claude
```